Numbers Game – Square, listed in the Claude marketplace as NumbersGame MCP Square, is built for accounting firms that have many clients. One Numbers Game login covers every client that the firm connects. Within that login, each Square location is kept separate. The plugin's purpose is to book each client's Square point-of-sale activity into that client's QuickBooks Online or Xero books from Claude.